**Counting declined prompts and spoken replies in an evaluation**

*My harness tallies results where `message.refusal` has a value, and it saves `message.audio` when present. Running Claude through the OpenAI SDK, both tallies stay at zero. Should I trust that?*

Don't read anything into those zeros. The Claude API's OpenAI SDK compatibility layer always leaves `choices[].message.refusal` and `choices[].message.audio` empty, whatever the prompt was. Your harness gets no refusal data and no audio data from them, so an empty `refusal` tells you nothing about whether the prompt was declined. The message fields that do carry data are `role`, `content` and `tool_calls`, all fully supported. The `audio` request field is ignored as well.